**The Design systems template for Claude artifacts**

Design systems is an artifact template in Claude, one of the starting points users choose when they create an artifact. It captures colors, fonts, and components once, and Claude then applies them to new decks and designs. On Team and Enterprise plans, an admin makes it available by turning it on under Templates in Organization settings > Artifacts.